Dmitri develops a plugin locally and loads his working copy with `--plugin-dir`. The released version, with the same manifest name, is installed from a marketplace. He wants to compare against the released version and worries that turning off his working copy will leave him with neither.

It won't. In a Claude Code terminal session, an enabled session-only plugin, such as one from `--plugin-dir`, replaces a same-named marketplace or skills-directory plugin. A disabled one doesn't shadow anything. Once Dmitri sets its id to `false` in any settings file, the marketplace copy loads. For a manifest name of `hello-plugin`:

```json
"enabledPlugins": {"hello-plugin@inline": false}
```

The same holds if the other copy is a skills-directory plugin under `~/.claude/skills/` or the project's `.claude/skills/`: that copy loads in place of the disabled session-only one.